**`aws-external-anthropic` as the SigV4 service name**

`aws-external-anthropic` is the service name to use when a Create Session request for Claude Managed Agents (beta, POST `/v1/sessions`) is signed with AWS SigV4 on Claude Platform on AWS. In curl it is the last segment of the provider string given to `--aws-sigv4`, after `aws`, `amz` and the region. The same text also opens the hostname, `aws-external-anthropic.$AWS_REGION.api.aws`.

```bash
--aws-sigv4 "aws:amz:$AWS_REGION:aws-external-anthropic"
```